**Name clashes when the new folder isn't empty**

Ingrid, a school administrator, points Claude Desktop's storage folder, in Settings, at a documents folder she already uses. Afterwards her own edited `budget.xlsx` seems to be missing, and she notices a new subfolder that she is tempted to delete.

When the chosen folder already has a different file with the same name, Claude Desktop moves that file to a subfolder whose name starts with `Replaced files`. Ingrid's edited spreadsheet is there, so she checks the subfolder for edits worth keeping before deleting it. The version of the app matters: Claude Desktop versions released before December 17, 2026 may overwrite the existing file instead of moving it. On one of those versions, she should choose an empty folder as the new storage folder.